**Subgroup projects on GitLab get no issue link**

Marek is a platform engineer whose company arranges its gitlab.com projects in groups and subgroups. In Claude Code he sees `infra/tools#9` come up clickable, but `infra/networking/dns#9` never does, and he suspects a broken terminal setting.

Nothing is misconfigured. Claude Code turns an issue mention into a link only when it has the two-part shape `owner/repo#123`. A nested GitLab path, such as `group/subgroup/project#123`, has an extra level and is left as plain text. Changing `FORCE_HYPERLINK` addresses hyperlink detection in the terminal, which is a different matter from the shape of the reference.

For issues in nested projects, Marek opens them in GitLab himself. Two-part references keep linking to `https://gitlab.com/owner/repo/-/issues/123` because his remote is on gitlab.com and his terminal supports hyperlinks.